Button, image, social links and text blocks in a draft email each have two tools in Claude, one to add and one to replace, for example `draft_campaign_add_button_block` and `draft_campaign_replace_button_block`. A single tool named `draft_campaign_remove_block` sits beside them. Style tools are `draft_campaign_update_section_style` and `draft_campaign_update_global_styles`, and the family is completed by `draft_campaign_get_email_summary`, `draft_campaign_get_branding`, `draft_campaign_create` and `draft_campaign_finalise_email`. These `draft_campaign_` tools come with the Campaign Monitor plugin in the Claude marketplace.